**Q: To resume a Claude web search that halted with `pause_turn`, I should add a user message saying "keep going" and tidy up the partial reply, right?**

Leave the partial reply alone. The Claude API can pause a long-running web search turn and return `stop_reason: "pause_turn"`. You continue by sending the paused assistant message back unchanged in a new request. This Python sketch treats `body` as the parsed Messages API response:

```python
if body["stop_reason"] == "pause_turn":
    messages.append({"role": "assistant", "content": body["content"]})
    # send a new request with these messages
```

Editing is risky because a missing or modified `encrypted_content` causes a 400 validation error. If the request enables Resumable Messages, which are in beta, continue with the response's resumption token.